Amazon Bedrock and Amazon Bedrock (bedrock-runtime) have similar names but are listed as separate platforms for Claude, and their token counting support is not the same. Token counting estimates a message's input tokens before sending. For the Messages API, Amazon Bedrock supports it with all models. The bedrock-runtime platform supports it with Claude Opus 4.6, Claude Opus 4.5, Claude Sonnet 4.6 and Claude Haiku 4.5 only, and there it works through Amazon Bedrock's `CountTokens` API.